**Q: "Auditability and operational control" sounds abstract. What would the MCP Financial Services Interest Group actually talk about under that heading?**

The Financial Services Interest Group (FSIG) of the Model Context Protocol (MCP) community illustrates the topic with a concrete case: if a connection drops after an order is submitted, what can the client establish about the outcome? More broadly, the topic is about identifying what a financial institution needs to know about an MCP tool call in order to review an action or investigate an incident. The dropped-connection case is posed as an illustrative discussion question. It is an example of what members may examine and is not a predefined deliverable, and the group's list of topics will evolve with community interest.